**Q: My Claude prompt already has a sample meal plan as an example. I assumed the example speaks for itself. Is there anything worth adding?**

Yes, add a brief explanation of why the example is ideal, which gives even better results. If your sample answer is wrapped in `<ideal_output>` XML tags, place the explanation right after the closing tag:

```
</ideal_output>
This meal plan is well-structured, provides detailed information on food choices and quantities, and aligns with the athlete's goals and restrictions.
```

That one sentence reinforces for Claude the specific qualities that make the output valuable: its structure, its detail about foods and quantities, and its fit with the athlete's goals and restrictions. Including this kind of reasoning about why an example is good is a best practice whenever it is possible.